While asking about a password reset, a user also tells a company's Claude-based help tool to write an essay on Roman history. What happens next affects how Claude Platform classifies the offering. If users can get the essay, or a piece of code, the product is promptable. If the tool takes its answers only from the developer's help content and declines all other requests, including this one, it is non-promptable. These are the two possible classifications of a support assistant.